**Is there a cap on web searches in Claude Code?**

*Long research session. Can Claude keep searching the web forever, or is there a ceiling? If there is, can I change it?*

There is a ceiling, and you can tune it. Claude Code 2.1.212 (July 17, 2026) added a session-wide limit on calls to the WebSearch tool, with a default of 200. Its purpose was to stop runaway search loops. The limit counts across the whole session rather than per message. To use a different number, set `CLAUDE_CODE_MAX_WEB_SEARCHES_PER_SESSION`, for example:

```
CLAUDE_CODE_MAX_WEB_SEARCHES_PER_SESSION=400 claude
```

A higher value gives a research-heavy session more room, and a lower value cuts off a search loop sooner.